**How to get Claude Code desktop notifications in iTerm2 over SSH**

These steps are for running Claude Code on a remote machine over SSH while iTerm2 runs on your desktop.

1. **Let iTerm2 forward the alerts.** Open **Settings > Profiles > Terminal**, check the **Notification Center Alerts** box, click **Filter Alerts**, and enable **Send escape sequence-generated alerts**. iTerm2 shows no Claude Code notification until this is done.

2. **Check the notification channel.** The `preferredNotifChannel` setting selects how Claude Code notifies you. Over SSH outside tmux, leave it at its default, `"auto"`; this holds for Ghostty and Kitty as well. Before Claude Code v2.1.326, name the terminal on the machine that runs Claude Code, using `"iterm2"`, `"kitty"` or `"ghostty"`:

   ```json
   {
     "preferredNotifChannel": "iterm2"
   }
   ```

3. **Open a path through tmux, if you use it.** Desktop notifications from a Claude Code session inside tmux do not reach the outer terminal by default. Add this line to `~/.tmux.conf`, apply it with `tmux source-file ~/.tmux.conf`, and restart Claude Code:

   ```bash
   set -g allow-passthrough on
   ```

   With that line, notifications come from a visible pane only. A pane in a tmux window that you aren't viewing sends none. tmux releases older than 3.3 have no `allow-passthrough` option. With those releases, or with Claude Code before v2.1.326, set `preferredNotifChannel` to the terminal's name as in step 2.

4. **If nothing appears yet, look at the operating system.** Confirm in your OS settings that the terminal application has permission to show notifications, and confirm again that passthrough is enabled for any session running inside tmux.